Halfway through a long session with a sales-notes assistant, a user links their calendar service, which the product reaches as an MCP server. The developer wants Claude to use it immediately, without restarting the chat or losing Claude's earlier reasoning.

On Claude models with preserved thinking, such as Claude Fable 5.2, changing the tools sent earlier can make later thinking invalid, so the new server is appended to the conversation. When connecting a server late through the Claude API's MCP connector, define its `mcp_toolset` in a `tool_addition` block, the system-message block that gives Claude more tools mid-conversation.

The request needs two beta headers. The first is `inline-tools-2026-09-15`. The second is one of `mcp-client-2026-09-15` or `mcp-client-2026-11-21`. Check platform support for these headers, and keep the system message in place on later requests.